**Why early draw calls fail on a Zoom camera overlay**

A draw call issued right after a Zoom app starts a camera overlay may fail because the browser engine behind it, the Chromium Embedded Framework (CEF), has not finished initializing. Two ways to wait are given in the Zoom plugin's Layers API reference. The preferred one places the drawing in a listener for `onRenderedAppOpened`; the alternative checks the running context, as below. The reference calls this problem the Camera Mode CEF race condition in the Zoom Apps SDK Layers API.

```javascript
const { runningContext } = await zoomSdk.getRunningContext();
if (runningContext === 'inCamera') {
  // CEF is ready, safe to draw
}
```